**Q: With a big planner model and small worker models in Claude Managed Agents, how much input actually bills at the cheap price?**

Most of it, in the example Anthropic measured. The Claude Cookbook notebook on the orchestrator pattern, published July 2, 2026, has a frontier orchestrator plan and synthesize while cheap workers read web pages to verify twenty facts. On the authors' runs, 84-98% of that two-model team's input tokens were billed at the worker rate. Those runs were made before the notebook moved to the `multiagent_20261001` type. The share was high because the orchestrator never touches a raw web page and receives only distilled findings. Token volumes vary between runs, so measure your own share from each thread's `usage`.